**Getting Claude's answer about an image as one string**

To print or store what Claude wrote about a picture, the reply's text has to be gathered from the response that the Claude API returned. With the Anthropic Python SDK, the Claude Cookbook's image tutorial of March 3, 2024 loops over the reply's blocks, skips any that are not text, and concatenates the rest. The filter is `block.type == "text"`, applied to `response.content`, where `response` is the result of `client.messages.create`.

```python
"".join(block.text for block in response.content if block.type == "text")
```